A contractor inherits a Linux program that is supposed to join Zoom meetings and doesn't. She is about to spend the afternoon stepping through code, but she wants a short list of basics to rule out first.

The Zoom plugin, a Claude plugin for planning, building and debugging Zoom integrations, includes such a list. The plugin lives under `partner-built/zoom-plugin` in Anthropic's `knowledge-work-plugins` GitHub repository, and the file is `skills/meeting-sdk/linux/RUNBOOK.md`, titled "Meeting SDK Linux 5-Minute Preflight Runbook". Its opening instruction is "Use this before deep debugging."

The runbook covers integrations that embed Zoom's Meeting SDK on Linux. It describes itself as a recommended operational convention, not a required skill file. The skill's entrypoint is `SKILL.md`, so the runbook supplements that file and does not replace it.